**Somewhere for the assistant to work**

An amateur astronomy society wants Claude to process members' observation spreadsheets, and its volunteer developer assumed he would have to lend a spare laptop for the job. Claude Managed Agents lets him create a cloud environment instead, the resource that a session is attached to when it starts.

In the Python SDK, `client.beta.environments.create` takes a `name` and a `config` dict:

```python
import anthropic

client = anthropic.Anthropic()

environment = client.beta.environments.create(
    name="observation-logs",
    config={
        "type": "cloud",
        "networking": {"type": "limited", "allow_package_managers": True, "allow_mcp_servers": True},
    },
)
print(environment.id)  # env_...
```

The returned object's `id` begins with `env_`, and that value is passed as `environment_id` to `client.beta.sessions.create`. Creating the environment in code suits cases where provisioning has to be programmatic. The recommended default is a version-controlled definition synced with the CLI command `ant apply`.